**Compatibility sheet: self-hosted worker operations in Claude Managed Agents**

Monitoring and stopping self-hosted workers is part of the Managed Agents beta, identified by the header `managed-agents-2026-04-01`.

**Models**

| Family | Model IDs |
| --- | --- |
| Fable | `claude-fable-5-2`, `claude-fable-5-1`, `claude-fable-5` |
| Mythos | `claude-mythos-5-2`, `claude-mythos-5-1`, `claude-mythos-5`, `claude-mythos-preview` |
| Opus | `claude-opus-5-6`, `claude-opus-5-5`, `claude-opus-5`, `claude-opus-4-8`, `claude-opus-4-7`, `claude-opus-4-6`, `claude-opus-4-5-20251101` |
| Sonnet | `claude-sonnet-5-6`, `claude-sonnet-5-5`, `claude-sonnet-5`, `claude-sonnet-4-6` |
| Haiku | `claude-haiku-5-5`, `claude-haiku-4-5-20251001` |

**Platforms (all beta)**

Three are supported: the Claude API, Claude Platform on AWS, and Claude Models on Google Cloud (Anthropic managed). The Google Cloud option requires a worker that you write, calling the Environments Work endpoints. On a cloud platform, different credentials stand in for the organization API key and the environment key.

**Operations**

Your monitoring tooling makes two calls: `GET /v1/environments/{environment_id}/work/stats` for queue state, and `POST /v1/environments/{environment_id}/work/{work_id}/stop` to shut a session down. Where you use the worker helpers, they own the claim and keep-alive loop, and you leave those endpoints alone.

| Client | Queue state | Stop |
| --- | --- | --- |
| Python, TypeScript, Ruby | `client.beta.environments.work.stats()` | `client.beta.environments.work.stop()` |
| Go, C# | `client.Beta.Environments.Work.Stats()` | `client.Beta.Environments.Work.Stop()` |
| Java, Rust | `client.beta().environments().work().stats()` | `client.beta().environments().work().stop()` |
| PHP | `$client->beta->environments->work->stats()` | `$client->beta->environments->work->stop()` |
| CLI | `ant beta:environments:work stats` | `ant beta:environments:work stop` |

When authenticating with the organization API key, make both calls from outside the worker host. Setting `ANTHROPIC_API_KEY` on that host hands agent tool calls access to an organization-scoped credential.